**Where the record of Claude's work in Slack is kept**

When Claude works on a task in a Slack thread, what it read and said there is stored on Anthropic's side as well as appearing in Slack. This stored record lets the session pick up where it left off when someone replies, for as long as the session is kept. In Claude Tag it is called the session transcript, and Anthropic keeps one for every session. Removing a Slack message or thread leaves the transcript's copy in place.